**Three effects of switching a `passthrough` ID mid-conversation**

`passthrough` is the `access_type` of a user profile for a company that buys API access from you. On the Claude API, moving a conversation between that profile's ID and another ID, or no ID, in either direction has three effects:

* The API can drop earlier thinking blocks, and the model (such as `claude-opus-5-6`) answers without that reasoning.
* Token counts can leave those blocks out.
* A request to continue a message thread returns `404`.

Send the same ID on every request, including token counting. In the Python SDK:

```python
message = client.messages.create(
    model="claude-opus-5-6",
    max_tokens=1024,
    messages=[{"role": "user", "content": "Hello, Claude"}],
    user_profile_id=profile_id,
)
```